**A new analyst needs access this morning**

Priya manages identity at a logistics firm. A new analyst joined the data team today, and Priya has already added him to the right Okta group. He still can't use the features that group should give him in Claude, and his manager wants him working before lunch.

Her Claude Enterprise organization pulls identity provider groups in through SCIM, the directory sync that lets those groups be assigned to custom roles. A member picks up the group's custom role on the next sync, but Priya doesn't have to wait for the scheduled one. She opens the Groups section of Organization settings and clicks "SCIM sync," which forces an immediate sync. The group's permissions apply only if the analyst's role is set to "Custom." Role changes may take up to 15 minutes, and he may need to refresh his browser.